Halfway through logging in to his airline account during a Claude task, Kwame got a phone call. He figured he could close the side panel, or just leave it alone, and the browser would wait under his control until he returned.

Neither option holds it for him. Claude's cloud browser, which runs on Anthropic's servers and is in beta with a gradual rollout on Pro, Max, and Ultra plans, returns control to Claude in two cases besides the hand-back button: after a time limit, and when the user closes the browser's panel. If Kwame is signed in at that moment, Claude stays signed in to the airline site in that task and can act as him. If he doesn't want that, he signs out first, from the site and from any account he used to sign in, such as Google or Apple.